For a guided way to get an issuer registered and a service account and federation rule created for an AWS workload, the Claude Console offers a wizard. A developer setting up Workload Identity Federation for the Claude API reaches it by opening `platform.claude.com/keys/workload-identity`, which is the Workload identity page, then clicking **Connect workload** and picking the tile labeled **AWS**.